# The customer role in the Zoom Cobrowse SDK

Co-browsing joins two different participants: a customer who shares a browser session and an agent who views it. The zoom-cobrowse-sdk skill, from the partner-built Zoom plugin in the anthropics/knowledge-work-plugins repository, treats this split as essential. In its view, a demo built around just one generic "session" user, with no separate customer and agent, falls short of real cobrowse operations.

In the production flow the skill calls most common, the customer, identified by `role_type=1`, opens the session before any agent appears. The backend creates or records the session and returns a customer JWT, a signed token for authentication. The customer SDK then starts and is given a PIN.

On the web page, this takes two calls. The first, `ZoomCobrowseSDK.init`, takes a settings object and a callback that receives `success`, `session` and `error`. The second comes after the page has fetched a JWT with `role: 1` from the token server:

```javascript
ZoomCobrowseSDK.init(settings, function({ success, session, error }) {...});
session.start({ sdkToken: token });
```

The settings object is where the customer page shapes what happens on the shared screen. The skill's example uses these values:

```javascript
const settings = {
  allowAgentAnnotation: true,
  allowCustomerAnnotation: true,
  piiMask: {
    maskCssSelectors: ".pii-mask",
    maskType: "custom_input"
  }
};
```

Annotation, meaning drawing on the shared screen, is switched on for both parties. Privacy masking is driven by a CSS selector: an input written as `<input type="text" class="pii-mask">` matches `.pii-mask`, and its contents are masked from the agent.